# Worked Example: Reading an Incoming Zoom Meeting Chat Message

Suppose a Windows C++ app built on the Zoom Meeting SDK should log every chat message with its sender, its audience and its thread. The chat example in the partner-built Zoom plugin for Claude (repository anthropics/knowledge-work-plugins) does this inside one callback of the `IMeetingChatCtrlEvent` listener interface. That callback, `onChatMsgNotification(IChatMsgInfo* chatMsg, const zchar_t* content)`, runs when a new message arrives, and the example proceeds only if neither pointer is null.

```cpp
if (chatMsg && content) {
    unsigned int senderId = chatMsg->GetSenderUserId();
    const zchar_t* senderName = chatMsg->GetSenderDisplayName();
    const zchar_t* msgContent = chatMsg->GetContent();
    SDKChatMessageType msgType = chatMsg->GetChatMessageType();

    std::wcout << L"[Chat] " << senderName << L": " << msgContent << std::endl;

    switch (msgType) {
        case SDKChatMessageType_To_All:
            std::cout << "  (sent to everyone)" << std::endl;
            break;
        case SDKChatMessageType_To_Individual:
            std::cout << "  (private message)" << std::endl;
            break;
        case SDKChatMessageType_To_WaitingRoomUsers:
            std::cout << "  (to waiting room)" << std::endl;
            break;
    }

    const zchar_t* threadId = chatMsg->GetThreadID();
    if (threadId && wcslen(threadId) > 0) {
        std::wcout << L"  Thread ID: " << threadId << std::endl;
    }
}
```

The `IChatMsgInfo` object carries the message's details. `GetSenderUserId()` yields the sender's ID as an unsigned int, and `GetSenderDisplayName()` yields the sender's display name. `GetContent()` supplies the text, while `GetChatMessageType()` returns an `SDKChatMessageType`.

The switch sorts messages into three audiences. `SDKChatMessageType_To_All` marks a message sent to everyone, `SDKChatMessageType_To_Individual` marks a private message, and `SDKChatMessageType_To_WaitingRoomUsers` marks one sent to the waiting room.

The last test looks for a threaded reply. A message counts as threaded when `GetThreadID()` returns an ID that is both non-null and non-empty. A private message with an empty thread ID therefore logs two lines: the sender with the text, followed by "(private message)".